**Tool-count guidance in the `build-mcp-server` skill**

The tool-design reference of the `build-mcp-server` skill (`mcp-server-dev` plugin) ties the design of an MCP server to how many tools it exposes, using three bands:

| Tool count | Guidance |
|---|---|
| 1–15 | One tool per action; the reference calls this the sweet spot. |
| 15–30 | Still workable, but audit for near-duplicates that could merge. |
| 30+ | Switch to search + execute, optionally promoting the top 3–5 to dedicated tools. |